Letting Claude run page scripts and upload files through the beta browser toolset takes a driver subclass that implements both actions (`MyBrowser` below), your approval callable from `makeConfirm()`, your URL policy, and a file policy for uploads. In the TypeScript SDK these go to `confirm`, `urlPolicy` and `filePolicy` (Python: `confirm`, `url_policy`, `file_policy`), while `configs` enables `javascript_exec` and `file_upload`.

```typescript
import { BetaNodeFilePolicy } from "@anthropic-ai/sdk/helpers/beta/toolsets/node";

const browser = new MyBrowser(backend, {
  configs: { javascript_exec: { enabled: true }, file_upload: { enabled: true } },
  confirm: makeConfirm(),
  urlPolicy,
  filePolicy: new BetaNodeFilePolicy({
    uploadRoots: ["/task/uploads"],
    downloadDir: "/task/downloads",
    exposeDownloadPaths: false
  })
});
```